**Variable-prefix workaround for hooks that add secrets**

The variable-prefix form is how a Claude Code hook can keep passing a secret to a Bash command in auto mode. From February 16, 2027, under server-side classifier review, an action may not run if a hook adds a secret in a flag, header, or URL. When the Bash command doesn't read any variables, have the hook put the secret in a variable at the start:

```bash
GH_TOKEN=<token> gh pr list
```

For other actions, or if the command still doesn't run, use another permission mode.